A user who belonged to an RBAC group for only part of a UTC day still matches that group when artifact activity is filtered for that day; this is called time-of-usage attribution. The group can be named by its bare UUID or by the tagged `rbac_group_...` id that appears in responses and in the spend-limits API. This is how the `rbac_group_id` filter behaves on Get Artifact Activity, the Claude API's beta `GET /v1/organizations/analytics/artifacts` endpoint.

```text
filter[]=rbac_group_id:{id}
```